**Q: The very first prompt after someone installs my app takes a few seconds longer. I'm using App Attest with Claude for Foundation Models. Should I call `session.prewarm()`?**

The delay is attestation. With `.appAttest` auth in Claude for Foundation Models (a beta Swift package for the OS 27 betas), the first request on a fresh install attests the device with Apple. That takes a few seconds and happens once per install. Pay the cost at app launch by calling this on your `ClaudeLanguageModel`:

```swift
try await model.authenticateIfNeeded()
```

It throws if attestation fails, for example with an unregistered client ID or an unsupported device, so the app finds out before the user's first prompt. `session.prewarm()` starts attestation too, but only as a fire-and-forget hint that reports no errors. Prefer `authenticateIfNeeded()` whenever the app should react to failure.